**Where inference data is written with External Storage**

Anthropic can write inference data into a bucket that belongs to the organization's own cloud account. The writes follow attachment: every Workspace that has the bucket attached is a source of that data. In the Claude API this bucket is called External Storage, a beta feature (registered with `anthropic-beta: efs-2026-10-01`), and it appears in responses as a `BetaExternalStorage` object marked with `"type": "external_storage"`.